**`--debug-file <path>` (Claude Code CLI)**

`--debug-file` writes Claude Code's debug logs to a specific file path. It implicitly enables debug mode, so adding `--debug` just to switch the mode on is unnecessary. The flag takes precedence over `CLAUDE_CODE_DEBUG_LOGS_DIR`, which means the path on the command line wins when both are set.

```bash
claude --debug-file /tmp/claude-debug.log
```